**Q: If a Claude Code plugin is in the "official" marketplace, I take it Anthropic wrote it?**

Often it didn't. Most of what `claude-plugins-official` lists comes from partners and other authors. Tool vendors, for instance, publish plugins there that connect Claude Code to their services. Anthropic maintains a smaller set of its own, such as `commit-commands`, `code-review`, `feature-dev`, and the language server plugins.

The catalog changes often, so check the current contents directly. Search the **Discover** tab of `/plugin` in a Claude Code session, or browse Claude Marketplace at claude.com/marketplace/plugins on the web.